Auditing a Claude Sonnet 5 codebase for a model upgrade meant asking five questions. Does it disable thinking with `"disabled"`? Does it force tool use through `tool_choice` type `any` or `tool`? Does it reuse thinking blocks across models or conversations? Does it send the `computer_20251124` computer use tool on the Claude API or Claude Models on Google Cloud (Google managed)? Does it give the advisor tool Claude Opus 4.8, Claude Opus 4.7, or Claude Sonnet 5 as the advisor? Each question matched a breaking area that Anthropic listed for Claude Sonnet 5.5 at its September 28, 2026 launch.